# Retry, Abort or Check Settings: A Decision Guide for Zoom Meeting SDK Bots

The Meeting SDK Bot (Linux) guide, part of the partner-built Zoom plugin in the anthropics/knowledge-work-plugins repository, describes a bot that joins a Zoom meeting as a visible participant. The bot joins with an OBF ("on behalf of") token that belongs to a Zoom user, called the token's owner. When a join fails, the error code determines the response.

**Is the owner missing?** `MEETING_FAIL_OBF_OWNER_NOT_IN_MEETING` means the token's owner is not in the meeting yet. Retry, because the owner might join soon.

**Is the timing wrong?** Two codes report a meeting that has not started, and each has its own limit on retrying:

- For `MEETING_FAIL_MEETING_NOT_EXIST`, retry only if the meeting's end time has not been reached.
- For `MEETING_FAIL_MEETING_NOT_START`, keep retrying until the start time.

**Is an input bad?** Abort in two cases:

- `MEETING_FAIL_INCORRECT_MEETING_NUMBER` signals a wrong meeting ID, which the guide classes as a configuration error.
- `MEETING_FAIL_INVALID_TOKEN` signals an OBF token that is invalid or expired, so a new token is needed.

**Did the join succeed but raw recording get refused?** A bot inside the meeting calls `CanStartRawRecording()` to check whether it may access raw audio and video. If the call returns anything other than `SDKERR_SUCCESS`, the guide's sample code logs the error, prints a hint and returns:

```cpp
cerr << "[BOT] Check: Raw Data entitlement enabled in Admin settings?" << endl;
```

The hint directs the developer to confirm in Admin settings that the Raw Data entitlement is switched on.